**Replacing an MCP tunnel's token**

To stop an MCP tunnel's current token from being accepted for new connections and get a replacement in the same call, the Claude Admin API has a beta rotation operation. Its name is Rotate Tunnel Token, and its route is:

```
POST /v1/organizations/tunnels/{tunnel_id}/rotate_token
```

Anyone building something new should look to `/v1/tunnels` on the Claude API instead, because this Admin API route is deprecated and is due for removal once a migration window ends.